`inputTransformations` (Java, PHP), `InputTransformations` (C#, Go) and `input_transformations` are spellings of one array at the top level of a Claude Sonnet 5.6 response. It lists the thinking blocks that the API dropped. Blocks are dropped when they fail the check that nothing before them has changed and the request sets `prefix_mismatch_behavior` to `"drop_block"`. That setting sits in `thinking.block_binding` and is sent with the `thinking-binding-controls-2026-08-01` beta header.